**I figured Specialized Access has a much longer control list than Red Team Access. How different are they for a constrained product?**

In the access tier summary of the Anthropic Cyber Defender Program Requirements, which apply to approved Cyber Verification Program offerings, the two lists for a Constrained Offering match. Both tiers call for customer data kept separate, vulnerability management, misuse logging and monitoring, a fallback if model access is suspended, a pen test before general availability, and a written threat model. The one difference is the formal review, which covers productizing with Red Team Access capability at one tier and Specialized Access capability at the other. Matching summaries don't guarantee identical obligations, since Anthropic can send added written requirements at either tier, and the full requirements still apply.